**Q: I'm on Claude Pro and sent a friend an "Anyone with the link" artifact. He says it's nearly empty. Why?**

He probably isn't signed in. People who aren't signed in to Claude can't see information an artifact saves, so an artifact that keeps most of its content there shows them little or nothing. After signing in, people outside your organization can read the saved information but can't change it. On Pro, Max, and Ultra plans, "outside your organization" means anyone other than you, which includes your friend. Outsiders and signed-out visitors who only have the link see the artifact, but the parts that use connected apps or Claude don't work for them, and they can't see or add comments.